`NOTION_API_KEY`, configured with the `auth` object below, is a Claude Managed Agents vault credential restricted in two ways. The `limited` networking entry lets the secret be substituted only on requests to `api.notion.com`, and `injection_location` places it in request headers while leaving bodies alone. The session's environment must also be able to reach that host.

```json
"auth": {
  "type": "environment_variable",
  "secret_name": "NOTION_API_KEY",
  "secret_value": "ntn_your-secret-here",
  "networking": {"type": "limited", "allowed_hosts": ["api.notion.com"]},
  "injection_location": {"header": true, "body": false}
}
```